`ZoomCCInterface.sharedInstance()` is the manager of the Zoom Contact Center SDK for iOS, according to the `contact-center/ios` skill in the partner-built Zoom plugin for Claude. The skill's SDK surface summary pairs it with two other names: `ZoomCCContext` is the context type, and `ZoomCCItem` represents items. The summary gives them in this form:

```
Manager: ZoomCCInterface.sharedInstance()
Context: ZoomCCContext
Items:   ZoomCCItem
```